**Lindy's vision of an AI employee and the model it needed**

Luiz Scheidegger, Head of Engineering at the AI automation platform Lindy, described the company's aim in Anthropic's case study: "The vision has always been to build an AI employee that provides both maximum capability and maximum ease of use." Lindy's challenge was finding an AI model that could power agents able to handle ambiguous tasks, make complex tool calls and communicate naturally, all while maintaining the reliability that enterprise customers demand.